**The federation issuer object**

When the Claude API's beta Create Federation Issuer endpoint (`POST /v1/organizations/federation_issuers`) succeeds, it returns HTTP 200 and a record of the external OIDC identity provider that the organization now trusts for workload identity federation. The record has fifteen fields, which fall into four groups.

*Identity.* `type` holds `federation_issuer`. `id` is a tagged ID whose prefix is `fdis_`; `fdis_01SDCCSbTxrXDpWc1phhtcfK` is an example. `name` is the slug the admin chose, and `issuer_url` is the `iss` claim value that incoming JWTs must match exactly.

*Verification.* `check_jti` says whether single-use replay protection applies to tokens that carry a `jti` claim, and `max_jwt_lifetime_seconds` caps the spread from `iat` to `exp`. `jwks` describes how signing keys are obtained. In the example response for a GitHub Actions issuer, its `type` is `discovery` and two more fields, `ca_cert_pem` and `discovery_base`, sit beside it.

*Key polling.* `poll_status` gives the live state of Anthropic's JWKS polling for the issuer. It contains a number, `consecutive_failures`, and two timestamps, `last_fetched_at` and `next_poll_at`. It is typically null for inline-key issuers, when the status is temporarily unavailable, or before polling has started. `jwks_polling_disabled_at`, if set, means the poller paused after repeated fetch failures.

*History.* Three timestamps each have a matching actor field: `created_at` with `created_by_actor_id`, `updated_at` with `updated_by_actor_id`, and `archived_at` with `archived_by_actor_id`. Actor IDs start with `user_` or `svac_`. Once `archived_at` is set, all rules that reference the issuer reject token exchange.